CI pipelines that manage an Anthropic organization through the Admin API shouldn't sign in interactively the way a person at a terminal does. They rely on workload identity federation, set up with two matching pieces: a service account with `organization_role` set to `admin`, and a federation rule that targets it with `oauth_scope: org:admin`. Creating that one rule is a manual step, done by a person in the Claude Console.